**The `app.ontoolresult` handler**

`app.ontoolresult` is the primary data-in path for an MCP app widget built on `@modelcontextprotocol/ext-apps`. It fires when the tool handler's return value is piped to the widget, and a typical handler parses it with `JSON.parse(content[0].text)`. Anthropic's `build-mcp-app` skill warns that it must be set before `await app.connect()`, because the result may arrive immediately after connection.

```js
app.ontoolresult = ({ content }) => {
  const data = JSON.parse(content[0].text);
  renderUI(data);
};
await app.connect();
```